# Decision guide: which marketplace should a new Plugin go into?

Create Plugin (`POST /v1/organizations/plugins`) in the Claude Plugins API puts each new organization-owned Plugin into a plugin marketplace. The API is for Claude Enterprise organizations only, and not for those with HIPAA readiness enabled.

**Omit `marketplace_id`** to use the organization's library marketplace. This is an organization-owned `manual` marketplace, and it is created on first use.

**Pass `marketplace_id`** (an ID prefixed `marketplace_`) to target another marketplace. It must be owned by the organization and be of the `manual` kind, meaning its Plugins are uploaded. A marketplace synchronized from a repository is not a valid target.

The choice affects three things.

1. **Name collisions.** A `name` has to be unique within its marketplace. A taken name yields HTTP 409 with `plugin_name_taken`, plus `details.plugin_id` when a Plugin holds it.
2. **Skill name checks.** A Plugin bound for the library marketplace gets a 409 with `skill_name_taken` if one of its skills is named like an organization skill that the API does not list. The clashing name is in `details.skill_name`. Rename your skill or remove the organization skill in claude.ai.
3. **Installation default.** `organization_installation_preference` is the organization-wide setting each member receives unless an RBAC Group they belong to holds its own. Its values are `required`, `auto_install`, `available`, and `not_available`. While the Plugin has no setting of its own, it takes the marketplace's default and `organization_installation_preference_inherited` is true. Member-owned Plugins show null in both fields, since they use shares.